Teams calling Claude through Amazon Bedrock's `bedrock-runtime` can summarize old turns while preserving recent ones by using the InvokeModel API and placing the beta in the body of the request. The same capability exists on Microsoft Foundry, Claude Models on Google Cloud (Google managed), Claude Platform on AWS, Amazon Bedrock and the Claude API itself. On all of them the feature, keep-tail compaction, has beta status.